**Q: Spinners, progress animations and box-drawing lines in Claude Code make a mess of what my screen reader says. Can I get rid of them?**

Turn on Claude Code's screen reader mode, which removes visual decorations. Spinners, progress animations and in-place redraws (screen content that updates where it already sits) are turned into plain text that reads in order. Decorative characters, such as box-drawing lines, are removed altogether. You need Claude Code version 2.1.181 or later. Run `claude --ax-screen-reader` to use the mode for one session, set `CLAUDE_AX_SCREEN_READER=1` for every session in a terminal, or add `"axScreenReader": true` to `~/.claude/settings.json` to keep it on permanently.